The name Claude Mythos 5 refers to Claude Fable 5 as Anthropic offers it for defensive cybersecurity work. It is not a separate model: the specifications are those of Claude Fable 5, and so is the pricing, which is $10 per million input tokens and $50 per million output tokens. What the Mythos name adds is an access rule, because only organizations verified through Anthropic's verification programs can use Claude Mythos 5.